**A helper elsewhere in our codebase attaches extra fields to Claude requests. By the time the `MessageCreateParams` reaches my code it's already built. Can I see what was attached?**

Yes, the Anthropic Java SDK exposes three underscore-prefixed accessors on the built params object, one for each builder method that adds undocumented parameters:

- `_additionalHeaders()` reads back what `putAdditionalHeader()` added.
- `_additionalQueryParams()` reads back what `putAdditionalQueryParam()` added.
- `_additionalBodyProperties()` reads back what `putAdditionalBodyProperty()` added.

```java
System.out.println(params._additionalHeaders());
System.out.println(params._additionalQueryParams());
System.out.println(params._additionalBodyProperties());
```

While you are inspecting that helper, check where its values come from. The `putAdditional` methods should receive only trusted input data, since their values can replace ones that the client sets, and a name already set on the builder can be sent with both values.